# Design note: refresh timing and mixed versions on a Claude Desktop bootstrap server

An organization's bootstrap server is the HTTPS endpoint from which Claude Desktop fetches a user's configuration. Three client behaviors shape how that server should be built.

**The server controls refresh timing.** A response may include `expiresAt`, a number giving the Unix epoch time after which the client should fetch the document again.

```json
{
  "inferenceProvider": "gateway",
  "expiresAt": 1778700000000
}
```

The unit follows from the size of the number. At or above 10¹², as in this example, the app reads milliseconds. Below that threshold it reads seconds. The field is optional, and a response without it is cached for 1 hour.

**A failed refresh does not erase a working session.** If the re-fetch fails, Claude Desktop goes on using the last good response from the current session and retries. The degraded state is reserved for a session in which no usable response ever arrived. Because the full response is held in memory and not saved for the next launch, this fallback does not carry across a restart, so the endpoint still needs to be highly available.

**New keys can ship before new clients.** A Claude Desktop version that predates a key ignores that key when it appears in a bootstrap response. The server can therefore return keys ahead of a fleet upgrade without harming older installations. The configuration changelog records when each key became available, and each configuration key in the response schemas has an `x-availableInVersion` annotation naming the first release that reads it.